**Q: Our Claude organization owner says the Databricks connectors are added. I figured that meant they'd be working for me automatically. Is there something left for me to do?**

Yes. The owner's setup is only the first part. After an organization owner adds the Databricks connectors to Claude, each individual user still connects each one from their own connectors.

Check for more than one entry, because each Databricks server is a separate connector. There can be three: the Functions Server (Unity Catalog functions), the AI Search Server (semantic search), and the Genie Agent Server (natural language to SQL). Your owner may have named them something like "Databricks UC", "Databricks Search", and "Databricks Genie Agent". Authentication is handled via OAuth on Claude.ai and Claude Desktop.